To get a response without thinking from Claude Opus 5 on the Claude API, keep effort at `high` or below and send `thinking: {type: "disabled"}`. A 400 comes back if that value is paired with `xhigh` or `max` effort. Simply omitting `thinking` does not switch thinking off, because Claude Opus 5 then runs adaptive thinking, exactly as `{type: "adaptive"}` would. Even with thinking running, the response never includes the raw thinking tokens.